Where a legal memo is sent can cost it its protection. Anthropic's Commercial Counsel plugin states that public channels, company-wide lists, counterparty or opposing counsel, vendors and, for work product, clients all waive it. So when a user names a channel, distribution list, counterparty or "everyone" as the recipient, Claude is instructed to ask, before producing output, whether that recipient is inside the privilege circle. This step is the destination check in the vendor-agreement-review skill.